A defective DMCA notice, as the takedown skill in Anthropic's claude-for-legal ip-legal plugin describes it, has one of three problems: it misses an element required by §512(c)(3)(A), it lacks the statement made under penalty of perjury, or it is signed by someone without apparent authority. The skill cautions that the host may still act on such a notice. What changes, according to the skill, is the balance between the parties: the sender's exposure under §512(f), which creates liability for knowing material misrepresentations, goes up, and so does the recipient's leverage.